Members using the Claude for Microsoft 365 add-in under Claude for Government can, by default, pick, drag, or paste files into chat, and they can enter a mode in which Claude makes most edits to the open file without asking. The first ability is governed by **Attach files to chat** and the second by **Accept all edits**. Disabling the second takes **Skip all permissions** away as well. Administrators find both switches on the **Config** page, on the **Microsoft 365 features** card.